**First week with the Compliance API. My request to delete a claude.ai project hit a server error, a 500-something. Am I allowed to just try again?**

Usually, yes, but look at the response headers first. For a project in the new projects experience, a 5xx response or a timeout from Delete project calls for repeating the request with backoff, meaning you wait longer between successive attempts instead of resending immediately. The exception is an `x-should-retry: false` header: if it's present, don't repeat the call.

Needing more than one attempt is normal for projects with many sessions. A 503 with no error code can follow partial progress, and sessions deleted by then stay deleted. The endpoint is available only to Claude Enterprise organizations.